"We use Claude through Google Cloud" is all the handover note says, and the new maintainer of a veterinary appointment-reminder service needs to know which features she can count on.

The note is ambiguous, because two separate platforms match it:

- **Claude Models on Google Cloud (Anthropic managed)** is operated by Anthropic.
- **Vertex AI** is Google's platform, which the docs call "Claude Models on Google Cloud (Google managed)".

She first has to find out which one the service calls. If it is the Anthropic-managed platform, what Vertex AI supports tells her nothing. Availability there follows the first-party Claude API, apart from a specific list of exceptions. For example, MCP tunnels are not supported, Managed Agents webhooks are unconfirmed, fast mode depends on the model, and the docs don't list deleting user profiles.